**Launch is next week and we'll need more throughput overall. Which Admin API call bumps our organization's rate limits?**

There isn't one. The Rate Limits API on Claude Platform lets you read organization-level limits, but it can't update them. Higher organization limits have to be requested separately, outside this API.

The write operation it does offer, Set Workspace Rate Limits, changes only a workspace's overrides. Raising an override above the organization's value won't work around the ceiling: the API stores the number but enforces the lower of the workspace override and the organization-level limit. Before you ask for more, you can review headroom by listing current limits with `client.organization.rate_limits.list()` in the Python SDK and comparing them against past usage from the Usage and Cost Analytics API.